Keeping a blind intact involves several things a protocol should describe: making the intervention and the control or placebo as hard to tell apart as possible, guarding against laboratory measurements revealing assignment if such measures are used, and handling and reporting accidental unblinding. If a study lets certain investigators remain unblinded, for example to adjust medication, it should also say how the rest are shielded. The NIH-FDA Phase 2 and 3 protocol template in Anthropic's anthropics/healthcare repository lists these items in Section 6.3.